Finding relevant emails by searching iteratively is a job that Anthropic's email-agent demo assigns to a dedicated search specialist. The demo, a local-only email client in the anthropics/claude-agent-sdk-demos repository, describes its specialized helper agents in the "Email Agent Subagent Selection Guide" at `email-agent/agent/CLAUDE.MD`. That guide names a single available subagent, and it is this search specialist, called `inbox-searcher`.